**Q: I thought project sharing in Claude Enterprise was all-or-nothing. Can I turn it off for only some people?**

You can limit it by role. Projects are Claude's persistent workspaces for grouping conversations, reference files, and custom instructions, and Claude Enterprise administrators have two things that they can switch off: project sharing and public projects. The switch can apply to the whole organization or to particular roles. That means you can disable sharing for everyone, or disable it for one role while leaving it available to others. Project visibility defaults are also worth reviewing again as usage grows across the organization.